Hana's recipe app occasionally renders a blank card. Her backend logs say the agent run succeeded, so her code passed the data along, but nothing was there.

The bug is in how she reads results from structured outputs in the Claude Agent SDK, the feature that returns schema-validated JSON in the result message's `structured_output` field. A `subtype` of `success` says only that the run ended without an error subtype. It is no promise that an answer exists. A result counts as failed when `is_error` is `true` or when `structured_output` is missing, whatever the subtype says. In TypeScript, Hana needs all three conditions inside her loop over `query()` messages:

```typescript
if (msg.type === "result") {
  if (msg.subtype === "success" && !msg.is_error && msg.structured_output) {
    console.log(msg.structured_output);
  }
}
```

Results that fail this test belong on her error path, not on the screen.